**Q: Can I name a skill on my MCP server something like `PDF_Forms`? I was also thinking of `anthropic-skills` for a general bundle aimed at Claude.**

Neither name works. In a `skills/list` entry, `frontmatter.name` must be 1 to 64 characters made of lowercase letters, digits, and single inner hyphens. `PDF_Forms` has capitals and an underscore, while `pdf-forms` follows the rule. A leading, trailing, or doubled hyphen doesn't fit either.

The name must also match the last folder in the entry's `uri`, so `pdf-forms` pairs with `skill://pdf-forms/SKILL.md`.

Avoid `anthropic-skills` entirely. That name is reserved, and Claude can hide all of your server's skills if one of them has it.